**Q: If we hook our monitoring tool up to the Engineering plugin, the deploy checklist can suggest rollback thresholds for us instead of leaving blanks. Is that true?**

Yes, provided a monitoring connector is available. In that case the `/deploy-checklist` skill, from the Engineering plugin in Anthropic's knowledge-work-plugins repository, tells Claude to pre-fill the rollback trigger thresholds from your current baselines. The template's thresholds are the error rate percentage and the P50 latency in milliseconds, which otherwise appear as `[X]%` and `[X]ms` placeholders. The skill gives Claude a second instruction for the same connector: set up a post-deploy metric watch. Both steps are conditional on monitoring being connected.